With HIPAA readiness enabled, an organization's local session data in the Compliance API is restricted in two ways. It covers Cowork and Claude Code only, and it is stored for 30 days. Local sessions are those that users run on their own machines or in Claude add-ins. Zero data retention goes further: any session for which it is in effect is excluded from Compliance API session transcripts.